When the last workspace using an organization's External Storage (a bucket the organization owns) is detached from it by a workspace update or archive, the storage starts to drain. New data stops going to the bucket once the detach is in effect, and the data already written is kept until it expires. The Compliance API logs this moment as `org_external_storage_draining`. An update that the organization makes to its External Storage is logged under another name, `org_external_storage_updated`. Both values work in the `activity_types[]` filter of `GET /v1/compliance/activities`.